Marta maintains a small payments service, and its authentication code has had no tests for a year. Every sprint she promises herself she will write them, and every sprint something more urgent wins.

This backlog of dull work is what Claude Code, Anthropic's agentic coding tool, is suited to take over. It handles chores such as writing tests for untested code, fixing lint errors across a project, resolving merge conflicts, updating dependencies, and writing release notes. Marta can hand over the whole job in one line from her project directory by passing the request as an argument to the `claude` command:

```bash
claude "write tests for the auth module, run them, and fix any failures"
```

That single request asks Claude Code to write the tests, execute them, and repair whatever fails.